**I assumed memory stores are always a live filesystem mount. Does that hold when I host the Managed Agents sandbox myself?**

It holds only for `cloud` environments. There, Anthropic runs the container and exposes an attached `memory_store` resource as a live FUSE mount at `/mnt/memory/<name>/`. In a Claude Managed Agents `self_hosted` environment, the directory is a downloaded copy. The SDK's `EnvironmentWorker`, the Python, TypeScript or Go helper that polls for work and executes tools on your infrastructure, downloads each store to `/mnt/memory/<store-name>/` and then syncs it on an interval. The agent finds its memory under `/mnt/memory/` in both cases, but on self-hosted, changes travel through periodic syncs instead of a live mount.